**When tool results seem to go missing**

Fatima, a QA tester for an architecture firm's software team, notices that a log viewer shows the outcome of some built-in tool calls but leaves gaps for others. The viewer reads a session thread's events from Anthropic's beta Managed Agents API for Amazon Bedrock, and its code looks only for `agent.tool_result`.

That filter is too narrow. The result of a built-in tool call can be a `user.tool_result` event or an `agent.tool_result` event, so client code should handle both. The rule covers both ways of reading a thread's events, listing and streaming:

```http
GET /anthropic/v1/sessions/{session_id}/threads/{thread_id}/events
GET /anthropic/v1/sessions/{session_id}/threads/{thread_id}/stream
```

Fatima's bug report asks the developers to treat `user.tool_result` and `agent.tool_result` alike as possible carriers of a built-in tool's result, in the code for List Session Thread Events and in the code for Stream Session Thread Events.